Priya leads a small team that writes some services in Python and others in TypeScript. She wants to start building agents on Claude and would like one tool that gets a project going and later tells her whether it was built the way the documentation intends.

The Agent SDK Development Plugin fits that need. It lives in the folder `plugins/agent-sdk-dev` of Anthropic's `claude-plugins-official` GitHub repository and is made for creating and verifying Claude Agent SDK applications in both Python and TypeScript. Its scope runs across the lifecycle of such an application. At the start it scaffolds a new project on the latest SDK version. Afterwards it verifies the application against best practices and the patterns in the official documentation. Priya's Python and TypeScript developers can therefore use the same plugin.